**Porting guide: rewriting a Claude API service in another language**

A team has a Python service that calls the Messages API and wants to rewrite it. Anthropic publishes official client SDKs for Python, TypeScript, C#, Go, Java, PHP, Ruby, and Rust, the last in beta, so any of those is a possible target.

**What carries over.** Streaming, retries, error handling, and OpenTelemetry tracing are built into every one of the SDKs, along with type safety and an interface idiomatic to the language.

**What has to be rethought.** Concurrency follows each language's habits. The Python code may use the sync client or the async client, with Pydantic models. In Go, cancellation is context-based and the SDK uses functional options. In Java, asynchronous work uses `CompletableFuture`, and the SDK follows the builder pattern. The beta Rust SDK provides an async client with typed requests and errors.

**What to put in the dependency file.** The Python package is `anthropic` on PyPI. That name stays the same for Ruby (RubyGems) and Rust (crates.io). It changes for the rest: `github.com/anthropics/anthropic-sdk-go/v2` for Go, `com.anthropic:anthropic-java` for Java, `@anthropic-ai/sdk` on npm for TypeScript, `Anthropic` on NuGet for C#, and `anthropic-ai/sdk` on Packagist for PHP.

**What to verify.** Every major version of a client SDK sends a single API version by default. Check which one the old service's SDK sends and which one the new SDK sends. If the rewrite is also meant to adopt a new API version such as `2026-10-21`, the route is a new major version of the SDK.